The `anthropic.` prefix turns a Claude API model ID into an Amazon Bedrock model ID for the Claude 4.6 generation and later:

```text
claude-opus-4-8  ->  anthropic.claude-opus-4-8
claude-sonnet-5  ->  anthropic.claude-sonnet-5
```

Claude Opus 4.6 is the exception, because it also needs a suffix: `anthropic.claude-opus-4-6-v1`. No later Bedrock ID carries `-v1`. Anthropic dropped it beginning with Claude Sonnet 4.6, whose Bedrock ID is `anthropic.claude-sonnet-4-6`.